**A check failed in the second Compose project. Can I just rerun the step?**

*Doing a no-gap change on our Claude Enterprise MCP tunnel, and the new proxy never logged `mcp-proxy listening`.*

Remove the new project before trying again. In the deployment directory and the same shell, where `NEW` holds the second project's name, run:

```bash
docker compose -p "${NEW:?}" down
```

The same cleanup applies to all three checks in the procedure. Use it when the proxy log lacks `mcp-proxy listening`, when the tunnel client log lacks `relay authenticated` or has an `at capacity` line, and when the test with tool calls from Claude fails. Along with removing the project, undo or correct your edit right away, since the first project will read those files on its next restart.